**Design note: certificate renewal in the MCP tunnel Helm chart**

The proxy in an MCP tunnel on Claude Platform (research preview) holds a TLS server certificate signed by a CA. How that certificate is renewed depends on whether the Helm release has programmatic access, the mode in which a setup component provisions credentials through Workload Identity Federation.

With programmatic access, the chart deploys a CronJob whose name is the Helm `fullname` followed by `-cert-renew`. It executes `setup renew-cert` daily on the schedule in `serverCert.cronSchedule`, which defaults to `0 0 * * *` in UTC. Most runs do nothing: the job acts only once the certificate is within `serverCert.renewBefore` of expiring, 30 days by default.

The job's work stays inside the cluster. It takes the CA already stored in the Secret and signs a fresh certificate, calling no API and needing only the Kubernetes RBAC that the chart grants. Because the proxy hot-reloads from the Secret mount, the Deployment does not need a restart.

Without programmatic access the CronJob is absent. The operator goes to the retained `mcp-tunnel/` directory and signs with the existing CA, never a regenerated one:

```bash
export TUNNEL_DOMAIN=YOUR_TUNNEL_DOMAIN_HERE
openssl req -new -key data/tls.key -out /tmp/server.csr \
  -subj "/CN=${TUNNEL_DOMAIN}"
openssl x509 -req -in /tmp/server.csr \
  -CA data/ca.crt -CAkey data/ca.key -CAcreateserial \
  -out data/tls.crt -days 90 -extfile data/tls.ext
kubectl -n mcp-tunnel create secret generic mcp-tunnel-cert \
  --from-file=tls.crt=data/tls.crt --from-file=tls.key=data/tls.key \
  --dry-run=client -o yaml | kubectl apply -f -
```

The same hot reload picks up the result. Even where renewal is automated, the operator is responsible for monitoring expiry and confirming that each renewal completed.